A used-car dealership's pricing tool has Claude build a spreadsheet, and the developer filters the reply for any content block with "spreadsheet" or "excel" in its type name, hoping to find the result there.

The block to look for is named after the way the work was run. The request uses the Excel Agent Skill (`xlsx`), a pre-built Skill for creating and analyzing spreadsheets, with `claude-opus-5-6` and the required code execution tool. That tool runs a Skill's code through its Bash sub-tool, so the relevant blocks in the Messages API response have the type `bash_code_execution_tool_result`. Generated files appear inside such a block as `bash_code_execution_output` items. In Python:

```python
for block in response.content:
    if block.type == "bash_code_execution_tool_result":
        if block.content.type == "bash_code_execution_result":
            for output in block.content.content:
                print(output.file_id)
```

These are the result types that current code execution tool versions return. The printed ID goes to the Files API for download.